**Same number on each call until the next summary**

Picture a 128,000-token allowance and a client that summarizes its history twice. The first pass removes messages worth 45,000 tokens, and each request after it carries 83,000. The second pass brings the removed total to 70,000, and from then on each request carries 58,000. Between the passes the figure neither shrinks per call nor drops out of the request. That figure is `remaining` in `output_config.task_budget`, the field that Claude task budgets (beta on the Claude API, `task-budgets-2026-03-13`) use to continue a countdown across client-side compaction.